The replay codes for a message thread's continue request are `thread_not_found`, `thread_already_continued` and `thread_continue_in_flight`. Message threads (beta, Claude Messages API) keep a conversation on the server briefly, and each code tells hand-written code to resend the whole conversation in a new thread. This Python handler lets them pass through to that step:

```python
if code == "thread_unsupported_request" or (code == "thread_not_found" and replayed):
    threaded = False
elif code not in ("thread_not_found", "thread_already_continued", "thread_continue_in_flight"):
    raise
```

The first branch holds the exception: `thread_not_found` when the last reply came from a replay (`replayed` is true) switches threading off for that conversation.